Sandbox behavior can be configured from code in the TypeScript Agent SDK through the `sandbox` option. By default, that configuration and any inline `settings` travel to Claude Code as a command-line argument, which corresponds to the value `'argv'`. To send them over stdin instead, choose the value `'initialize'`. Both values belong to the `settingsDelivery` option. The option itself calls for Agent SDK v0.3.345 or later, and stdin delivery also depends on running Claude Code v2.1.327 or later.

```typescript
import { query } from "@anthropic-ai/claude-agent-sdk";

const result = query({
  prompt: "Run the build",
  options: {
    settings: inlineSettings,
    sandbox: sandboxConfig,
    settingsDelivery: "initialize", // stdin; the default 'argv' uses a command-line argument
  },
});
```